Can a developer give one subagent $2 and another $10 inside the same Claude Managed Agents session? No per-thread caps exist, so the answer is no. Every thread in a multiagent session draws on the same limit, with its consumption priced at its own served model, and the threads pause independently when the cap is reached. The single limit that they all share is the session budget.